**Borrowed certificate, no setup run: how later Docker Compose hosts differ**

A Docker Compose host that joins a Claude Enterprise MCP tunnel later relies on a server certificate and certificate authority (CA) from another machine. Setup must not run on it, and renewal must not be scheduled on it. The machine it borrows from was set up earliest and, unless you supply your own server certificate, ran the setup component. That machine is called the first host, and the later one is an added host.